A podcast producer who writes some JavaScript wants the host's face at the back, the show's frame over it, and possibly a live panel at the very front. She needs to control what covers what.

The camera mode quick start in the Zoom plugin of Anthropic's knowledge-work-plugins repository orders these layers with `zIndex`. Camera mode is the Zoom Apps SDK Layers API mode that draws over the user's own camera feed. The user's video is the background at `zIndex: 1`, a branded frame sits above it at `zIndex: 2`, and an optional webview overlay takes `zIndex: 3`:

```javascript
await zoomSdk.drawParticipant({
  participantUUID: myUUID,
  x: 0, y: 0,
  width: rtWidth, height: rtHeight,
  zIndex: 1
});

await zoomSdk.drawImage({
  imageData,
  x: 0, y: 0,
  zIndex: 2
});

await zoomSdk.drawWebView({
  x: 0, y: 0,
  width: rtWidth, height: rtHeight,
  zIndex: 3
});
```

The values `rtWidth` and `rtHeight` come from `renderTarget`, the virtual camera frame size, and `imageData` holds the frame's pixels.